**Re-running the commercial-legal cold-start interview on request**

The cold-start-interview skill in Anthropic's commercial-legal plugin (claude-for-legal repository) writes a team's practice profile, the config file that the plugin's other skills read. When a user explicitly asks to re-run setup, with words such as "let's redo the interview" or "my playbook changed", the skill directs Claude to conduct the interview again. Claude is also told to show a diff before it overwrites the existing profile.